**First project with Claude in Python. In what order should my `except` clauses go?**

Go from narrow to broad, because each class also catches its subclasses. All of these are in the `anthropic` package:

1. A per-status class, such as `NotFoundError` for 404.
2. `InternalServerError` for every 5xx.
3. `APIStatusError` for every error response, and for an error event in a stream.
4. `APIError` for all of the above plus client timeouts and connection failures before a response arrives. It doesn't catch a dropped stream.

A status with no class of its own, such as 402, is caught as `APIStatusError`; read `status_code` to identify it. `call_claude` is your own function:

```python
try:
    call_claude()
except anthropic.NotFoundError:
    ...
except anthropic.InternalServerError:
    ...
except anthropic.APIStatusError as e:
    if e.status_code == 402:
        ...
except anthropic.APIError:
    ...
```